`copyedit_section.md`, the copy-editing prompt of Anthropic's Clinical Trial Forecast skill, tells Claude to make its output 60–90% of the length of the input and never longer. It adds hard word ceilings for each part of a report:

- A Summary has at most 900 words.
- The narrative body, "How the forecast is built", has at most 3,500 words including tables.
- The appendix has at most 2,500 words.
- A chapter has at most 3,000 words.